Agent Skills gave Rocket Money a way to package executable scripts alongside instructions, not just prose. Seeing this is what crystallized the team's self-healing pattern for Rowan, its Claude-based financial agent. In that pattern, a routine task such as a cancellation runs as code until something breaks, and an agent then repairs it and returns it to code.